**Q: Must the compaction summary be a standalone message? My code prepends it to the first retained message's content.**

The Claude API allows both placements for the `compaction` block from on-demand compaction (beta `compact-2026-09-04`). It can lead the history as an `assistant` message of its own, or it can be the first content block of the first kept message, as your code does.

Tooling is where they differ. `prefix_diff.py`, the script that compares captured requests for changes that would invalidate preserved thinking, checks the kept turns only when the block is a separate message. If you depend on that check, switch to this Python shape:

```python
messages = [{"role": "assistant", "content": [compaction_block]}] + kept_turns
```

In either form, the block stays first on all later requests.